**Where's the detail? The session event stream in Claude Managed Agents tells me a subagent started and ended, but not which tools it called along the way.**

That stream is the primary thread, a condensed view. In Claude Managed Agents (beta), critical events from other threads are proxied to it, including blocking ones such as tool permission requests, but it doesn't carry a subagent's full activity.

To investigate one agent's reasoning and tool calls, read that agent's session thread. You have two options. Stream it live at `/v1/sessions/{session_id}/threads/{thread_id}/stream`, or list the thread's past events for its history. The thread ID comes from the `session_thread_id` field on the `session.thread_created` event. A thread's stream doesn't replay earlier events, so use the list for work that already happened.